The Enterprise Frontier Safeguards application, found under **Programs** in the Verification Portal (portal.anthropic.com), is the form that end customers use to apply to Anthropic for zero data retention (ZDR) on Covered Models. End customers are the customers of a Claude Platform vendor, and they apply from an enrollment link that the vendor sends. They fill in this application even if ZDR is all they need.